Competitor Shop Tracker for Etsy is a plugin listed in the Claude marketplace for keeping track of competitor shops on Etsy. With it, a seller can save shops to follow and see those shops' public sales, reviews and listing counts. It also lets the seller look at the most viewed listings of those shops and find tags that the seller's own listing does not use yet.